**I'm midway through typing something in Claude Code and need to ask a quick question first. Do I have to copy my draft somewhere?**

There's a stash for this. With text in the input, `Ctrl+S` puts it aside and clears the prompt so you can type something else. When the prompt is empty again, press `Ctrl+S` once more to restore it.

More than the words come back. Claude Code also restores the cursor position, any pasted content, and the input mode. If the stashed draft was a `!` shell command, for instance, it returns in shell mode. The restore happens only on an empty prompt, since pressing `Ctrl+S` with text present performs a stash.